Claude Mobile, the Claude app for iOS and Android, shows the tasks you started in Claude on the web or on desktop. In the unified Claude experience, where chat and Claude Cowork share one conversation, you can open such a task on your phone to see how far it has come, reply to questions Claude asks, and change its direction. Claude Mobile can also be the starting point: begin a task there, and Claude continues it in the cloud. Any task that needs files or apps on your computer still requires Claude Desktop to remain open.